Getting the actual content of a plugin version uses the endpoint GET /v1/organizations/plugins/{plugin_id}/versions/{version}/content. Go developers working with the Anthropic Go SDK reach it through `client.Organization.Plugins.Versions.Download`. Code that calls it handles a plain `*http.Response`, because this method hands back no typed SDK struct. The version goes in as the string argument after the context, and `params` below is a prepared `anthropic.OrganizationPluginVersionDownloadParams`.

```go
// resp is an *http.Response
resp, err := client.Organization.Plugins.Versions.Download(ctx, version, params)
```